**How do I make the Claude Agent SDK stop searching for tools and just give the agent all of them?**

Set the `ENABLE_TOOL_SEARCH` environment variable to `false`. That turns off tool search, the on-demand discovery of tools, and every tool definition is then loaded into context on every turn. Removing the variable won't do it, because tool search is on by default when the variable is unset. In the Python SDK you pass the value through the `env` option:

```python
options = ClaudeAgentOptions(env={"ENABLE_TOOL_SEARCH": "false"})
```

Keep the size of your tool set in mind first. Fifty definitions can use 10-20K tokens, and tool selection accuracy degrades with more than 30-50 tools loaded at once.